**How much of the stalled turn do you want to keep?**

The answer selects a recovery path when a Claude turn is unfinished and no token can be used. To keep none of it, omit the token and the turn's blocks from the request and clear its output from the screen. To go back to an earlier point, repeat a previous resuming request with its own token and blocks and drop the later responses; that token must be unexpired, and server tools may rerun. To keep the complete blocks, prepare the turn and append a `user` message. The Resumable Messages beta calls these Start again, Retry and Ask Claude to continue. `end_turn` and `tool_use` stops are handled differently.